**Reply to a colleague: why your `tiktoken` budget won't hold for Claude**

You asked whether the token figure from `tiktoken` is close enough for planning prompts to `claude-opus-5-6`. It isn't, and the error runs in the unhelpful direction.

`tiktoken` is the tokenizer that OpenAI built. Applied to text bound for Claude, it comes in low, by around 15-20% when the text is typical prose. A budget based on it therefore makes your prompts look smaller than Claude counts them. You might think of adding a fixed percentage to compensate, but the gap changes with the content: source code and non-English input are undercounted by much more. Your `CLAUDE.md` may mix prose with code, so one correction factor would not fit it.

Switching to `gpt-tokenizer` or another tokenizer of that kind doesn't help either, since their estimates are also wrong for Claude. The accurate number comes from the Claude API itself. Its token counting endpoint is named `count_tokens`, and at the HTTP level it is a `POST` to `/v1/messages/count_tokens`.

As you work in Python, the Anthropic SDK makes that request for you:

```python
from anthropic import Anthropic

client = Anthropic()
resp = client.messages.count_tokens(
    model="claude-opus-5-6",
    messages=[{"role": "user", "content": open("CLAUDE.md").read()}],
)
print(resp.input_tokens)
```

The object that comes back has an `input_tokens` attribute, and that value is the token count of `CLAUDE.md` for `claude-opus-5-6`. Put it in your plan in place of the `tiktoken` figure, and keep the `model` argument matched to the model ID that you send inference requests to.